Blocking an edit, checking an edit and alerting the user are three different jobs, and the claude-automation-recommender skill (claude-code-setup plugin) assigns each to its own Claude Code hook event in `hooks-patterns.md`. To stop changes to sensitive files or lock files, it recommends PreToolUse hooks. To format, lint, type-check or test code once it has been edited, it turns to PostToolUse hooks. Alerts to the user are handled by Notification hooks.